**Path names versus orchestration patterns in the Zoom plugin**

Getting a path name right and learning an orchestration pattern are separate needs, and the Zoom plugin in Anthropic's knowledge-work-plugins repository sends them to separate places. Orchestration patterns live in `../examples/`, which should not be treated as canonical for path names. Discovering and inventorying Zoom Conference Room Connector endpoints is the role of a file whose methods and paths, it says, were generated from the official Zoom API Hub `paths` object: `crc.md`.